An administrator at a university lab, Hana, keeps the shared workstations on Claude Code v2.1.290. A graduate student asks her to install an add-on whose clickable control holds something richer than one plain piece of text, and she wants to know whether the installed version is new enough.

It isn't. The add-on is a Claude Code mod, a plugin that draws interface by returning elements from a `ui.render` hook, and the control is a `Button` element with a `children` prop. A `Button` whose children are anything other than a single string requires Claude Code v2.1.295 or later.

Hana can update the workstations to v2.1.295 or newer, or the student can reduce the button's children to a single string. Either way, the student should set a meaningful `label`, since the VS Code extension draws it in place of the children.